An organization on the Claude API can trust an external OIDC identity provider for the RFC 7523 jwt-bearer grant, and that trusted provider is recorded as a federation issuer. After an administrator archives the issuer with `POST /v1/organizations/federation_issuers/{federation_issuer_id}/archive`, the beta Archive Federation Issuer endpoint sends the record back in its response. The type of that returned record is `BetaFederationIssuer`.